**I manage several reps and want a prospect list shared as a team segment in Common Room. What will I be asked?**

For a team segment, the prospect skill in the Common Room plugin tells Claude to ask which teams the segment is for and which owner field matches records to reps. Claude also asks two pinning questions: whether to pin the segment to each assignee's Home, and whether to pin it to their "My segments". The skill notes that the tool needs both of those answers, so have each one ready.

With your replies in hand, Claude is to set four values: `personaIds`, `assignment`, `addToHome` and `addToMySegments`. As with any save in this skill, the segment is written only with the seller's approval.